**Q: A teammate registered request headers on our Anthropic telemetry destination, and I've lost track of what they hold. I figured the Terraform data source would give me the values back. Will it?**

It won't. The `anthropic_beta_telemetry_destinations` data source in the Anthropic Terraform provider exposes only `header_names`, a read-only list of strings holding the names of the request headers registered on each destination. Header values are write-only and are never returned. You can use the data source to confirm which headers a destination has, but what was set for each of them can't be read from it.